An associate spends most of her week formatting slides to match house style. She can't code, and the engineering team has no time for her request, so she assumes automating it is out of reach.

At OffDeal, an AI-native investment bank, a banker solved this without engineers. Anthropic's case study reports that a banker built the branded presentation skill (a set of self-contained instructions) for Archie, the firm's agent on the Claude Agent SDK. The banker taught Claude the firm's design system: fonts, margins, indentation and 20 different slide templates. CEO Ori Eldarov said: "End-to-end, no engineering was required, and now every banker on the team can use it. We've created hundreds of decks since then." Each deck takes about an hour with Archie, compared with the 30 to 40 hours a traditional team would spend on research, production and review cycles.